A media engineer at a small production studio wants to pull the unprocessed picture and sound out of a live session on Windows, and also to feed a prepared clip back in as though it came from a webcam. She asks which formats to expect.

According to the Zoom plugin's `video-sdk/windows` skill, raw capture in the Zoom Video SDK for Windows delivers video as YUV420 frames and audio as PCM. The guides are `examples/raw-video-capture.md` and `examples/raw-audio-capture.md`. The skill lists `concepts/canvas-vs-raw-data.md` ahead of them for choosing an approach.

Sending works too. Custom video frames and custom audio can be injected into a session as a virtual camera or virtual microphone, using what the skill calls the external source pattern. `examples/send-raw-video.md` handles video injection, `examples/send-raw-audio.md` handles audio injection, and `concepts/sdk-architecture-pattern.md` explains the external source pattern.